The Bash edit diff in Claude Code is something Bash commands wait for, and version 2.1.333 (November 30, 2026) improved how long that wait lasts in very large git repositories. The release included a cutoff: after 8 failed tries with no quick success, Claude Code stops trying in that repository for the session.